**Q: I picked Fable 5.1 in Claude Code ages ago and saved it. After updating, my model shows `fable`. Did something reset my settings? My coworker's didn't change.**

That move was deliberate. Claude Code 2.1.321 (November 9, 2026), the release that made Claude Fable 5.2 the default Fable model, changed saved Fable 5.1 picks to move to `fable`. The timing depended on the plan: Pro and Max plans moved at once, while Team and Enterprise plans move once the organization allows it. A difference in plans could explain why your coworker's pick stayed put. To return to Fable 5.1, run this in Claude Code:

```
/model claude-fable-5-1
```